`brew install anthropics/tap/ant` is the Homebrew command that installs the `ant` CLI, the command-line tool for the Claude API, on macOS. The package comes from Anthropic's tap, `anthropics/tap`. Once the install finishes, a version check verifies that the CLI is in place:

```bash
brew install anthropics/tap/ant
ant --version
```